The request body of Create a Telemetry Destination, the Claude API's beta `POST /v1/organizations/telemetry_destinations` endpoint for registering an OpenTelemetry collector, has two required parameters: `endpoint_url` and `workspaces`. Three more are optional. `display_name` is a human-readable name of 1 to 255 characters, `headers` holds request headers for deliveries, and `traces` holds trace settings, each of which takes its default when `traces` is omitted.

```json
{
  "endpoint_url": "https://gateway.example.com",
  "workspaces": {"type": "all"},
  "display_name": "Main collector"
}
```